A Claude Code subagent that runs on a different model from the main conversation is unaffected by the effort level chosen for the session. To pick its level, set the `effort` field in its definition. The case differs for a subagent on the main conversation's model (forks, forked skills, and teammates aside): if no other effort source applies to it, it runs at the level picked in the session, such as with the `/effort` command, or set with the `--effort` flag.